**Every verbatim turn still takes its full space**

A recent turn containing a long reply occupies just as much input after compaction as before, if the application chose to resend it word for word. Only the summarized part of a Claude API conversation gets smaller. Moving the dividing point earlier, so that six turns survive instead of two, leaves less to summarize and so recovers less room. That trade-off is built into keep-tail compaction, the beta variant of on-demand compaction that uses the `compact-2026-09-04` header.